An operations director at a furniture distributor wants interview questions for a warehouse planner. Several colleagues will meet the candidates, and she needs each conversation to have its own questions.

The job-post-builder skill in Anthropic's Small Business plugin treats the interview process as a critical field in its Phase 1 role intake. The interview guide is organized by stage, and each stage gets its own question set. The skill has Claude ask four things:

- How many rounds or stages are there?
- Who conducts each stage: recruiter, hiring manager, peer, skip-level or panel?
- What is each stage meant to assess: culture fit, technical depth or cross-functional collaboration?
- Is there a take-home exercise or work sample at any stage?

The director's answers define the stages around which her guide is organized.